Every few days someone on Ines's team reports that Claude Code can't reach the ticket tracker they connected through an MCP (Model Context Protocol) server. She wants numbers on how often it happens.

Claude Code's OpenTelemetry event `claude_code.mcp_server_connection` is logged when an MCP server connects, disconnects, or fails to connect. Its attributes include `status` (`"connected"`, `"failed"`, or `"disconnected"`), `transport_type` (such as `"stdio"`, `"sse"`, or `"http"`), `server_scope` (such as `"user"`, `"project"`, or `"local"`), and `is_plugin`. `duration_ms` is the connection attempt's duration in milliseconds, and `error_code` appears when the connection failed.

The configured `server_name` and the full `error` message are included only with this variable set:

```bash
export OTEL_LOG_TOOL_DETAILS=1
```

Ines sets it alongside her telemetry configuration, then filters for `status` `"failed"` and groups by `server_name`.